Hana works on a mobile game and wants the worst open bug looked at each night while the studio sleeps. She also has a few timed tasks she created earlier from the Claude Code command line and is unsure what became of them.

She needs a scheduled routine in Claude Code, one kind of the routines Anthropic launched in research preview on April 14, 2026. A scheduled routine takes a prompt and a cadence, which can be hourly, nightly or weekly, and runs on that schedule. Anthropic's example prompt is close to her goal:

```
Every night at 2am: pull the top bug from Linear, attempt a fix, and open a draft PR.
```

Her older tasks carried over as well. With the April 14, 2026 launch, tasks created with `/schedule` in the Claude Code CLI became scheduled routines.